`sandbox.credentials` is a Claude Code setting that arrived in version 2.1.187 (June 23, 2026). It applies to commands that run in the sandbox and blocks them from reading two kinds of sensitive material: credential files and secret environment variables. Using the setting requires Claude Code 2.1.187 or a later version.